**Laurent Farci and Angela Stewart on MCP**

Laurent Farci, Chief Information Officer at .monks, and Angela Stewart, Vice President of Enterprise Solutions at Nasdaq, are both quoted in Anthropic's case study on Workato. Farci said: "MCP is quickly becoming the standard for how AI works with corporate applications." Stewart called MCP "the universal bridge between AI and enterprise action." MCP is the means by which Workato connects Claude to business systems.